While trying out a ticket classifier on a personal development machine, a developer can authenticate to the Claude API through CLI sign-in. When the same Claude ticket routing code runs as a service, Workload Identity Federation is a credential option for that setting. In either case, the project needs some credential for the Claude API before work begins.